A newly hired head of brand inherits an outdated style guide and suspects the company's strongest communicators stopped following it long ago. She needs a current picture without reading everything herself. The Brand Discovery feature of Tribe AI's Brand Voice plugin for Claude Cowork addresses this. It searches connected platforms such as Notion, Confluence, Google Drive, Gong and Slack for style guides, pitch decks, email templates, transcripts and design systems. According to its README, it distills the strongest brand signals into a single, current source of truth, grounded in how the company's best people actually communicate. She can run the command alone or add a company name:

```
/brand-voice:discover-brand
/brand-voice:discover-brand Acme Corp
```